**Q: First time trying `/capacity-plan` from Anthropic's Operations plugin. What should I have ready before I run it?**

Have four things on hand, because the skill asks for each of them:

1. **Team size and roles:** who you have.
2. **Current workload:** what those people are working on. You can upload this from a project tracker or describe it in your own words.
3. **Upcoming work:** what is coming next quarter.
4. **Constraints:** things like budget, hiring timeline and skill requirements.

The skill belongs to the Operations plugin in Anthropic's knowledge-work-plugins GitHub repository. Because a written description of the workload is accepted, you can supply that input even without a project tracker export.